The Wispr Flow integration for Claude exposes 16 tools, as shown on its Claude marketplace listing. They fall into five areas: meetings, calendar events, tasks, scratchpad notes and account information. Six tools concern meetings, four concern tasks, three concern the calendar and two concern scratchpad notes. Account information has a single tool, named `get_account_info`.